**`fallbacks`, `speed`, `available_on_other_model`: three names that rule out a batch**

These three names mark Resumable Messages (beta) work that a Claude Message Batch won't take. The first two are request fields, spelled `Fallbacks` and `Speed` in the C# and Go SDKs, and a turn that sets either one can't move to a batch. The third describes a token that a refusal on `/v1/messages` can return for a retry on another model. Batches don't accept that token, so it has to be sent to `/v1/messages`.